**Q: We never delete or shuffle thinking blocks, yet `prefix_diff.py` prints `CHAIN-BREAK` right after our conversation gets summarized. What else could set it off?**

Look for messages that were summarized but are still in the request. `prefix_diff.py` diffs consecutive Claude API request bodies to find edits that invalidate preserved thinking, which is the validation of replayed `thinking` blocks on models like Claude Fable 5.2 or Claude Opus 5.5. Its `CHAIN-BREAK` line is best known for a thinking block removed mid-sequence or a reorder, but unremoved summarized messages fire it too. Open the later request of the flagged pair and check whether messages that the summary covers were sent along instead of being removed. The line is a break rather than a warning, and it counts in the script's exit status.